**Link mode: symlink and `node_modules` requirements**

Link mode (`"mode": "link"` on a Claude Code `command` plugin source, not supported on Windows) loads the directory that the command prints in place, and it sets two conditions on that directory's contents. First, the install fails if any top-level entry is a symlink pointing outside the printed directory. Second, Claude Code skips the Node.js package dependency install for a link-mode plugin, so the command must print a directory that already includes `node_modules` with the packages the plugin needs.